Working with the ThoughtSpot REST API v2 is one of the topics that the ThoughtSpot Spottercode plugin covers. The plugin, found in the Claude marketplace, lets users search ThoughtSpot developer documentation and assigns separate guidance components to separate areas. For the REST API v2, the component that supplies the guidance is `get-rest-api-reference`.